**Credentials in a research preview MCP tunnel migration, compared**

Moving an MCP tunnel off the research preview in Claude Enterprise touches several credentials, and each has its own rule.

| Credential | Rule during migration |
| --- | --- |
| Tunnels API key | Revoke it before starting, and again after each later use of such a key |
| Connect token | Subject to the organization's IP allowlist |
| Research preview tunnel's token | Not restricted by the IP allowlist |
| Beta token | On release 3.0.0 or later, don't rotate it for an upgrade |
| Old Helm install's Secret | When replacing a beta tunnel, delete it after archiving |

The Tunnels API key matters if you installed with one. Helm writes the key into its release history Secrets, so it can be recovered from the cluster until it is revoked. Revocation belongs to someone with the Owner or Primary Owner role, who clicks **Manage keys** under **Tunnels API** in **Organization settings > Tunnels**.

The allowlist difference is easy to miss. A research preview tunnel's token works regardless of the IP allowlist, so a running old install proves nothing about the entries. An install that uses a connect token needs an allowlist entry.

A Beta token appears on some tunnels' pages in claude.ai. Rotating it disconnects the tunnel clients that use it, which is why an upgrade on release 3.0.0 or later leaves it alone.

The Secret comes last. For a tunnel with the banner "This is a beta tunnel", which is replaced by a new tunnel, each old Helm install's Secret is deleted once the old tunnel is archived. By default it is named `mcp-tunnel` and sits in the `mcp-tunnel` namespace.